**Plugins in the Claude Desktop sidebar (Claude for Government)**

Plugins is the sidebar item in Claude Desktop, connected to Claude for Government, where a user manages three kinds of add-ons: plugins, connectors, and skills. Earlier versions of the app label the same item Customize, so a user on an older version should look for that name. When a connector, plugin, or skill that the user expects does not appear there, the person to ask is the organization's owner.